**I'm writing instructions for an agent that will run on our Kubernetes cluster. Which command-line tools can I tell it to count on?**

With the published sandbox image for the `cma-sandboxes` Helm chart, which runs one Claude Managed Agents (beta) sandbox per session on your cluster, count on `bash`, `curl`, `jq`, and the `ant` CLI. The image is based on Alpine Linux, and those four are the tools named for it.

Don't write instructions that tell the agent to install whatever it lacks. The chart runs the image as a non-root user with a read-only root filesystem, so an agent can't install packages during a session. Extra tools such as Python or Git have to come from images that you build and host in your own registry.